A failed discovery request, or a gateway with no `/v1/models` endpoint, doesn't leave Claude Code's `/model` picker empty. It shows either the list saved at the prior startup or the built-in models. Claude Code refreshes the saved list each time it starts, and the `CLAUDE_CONFIG_DIR` directory holds it when that variable is set. Otherwise the file is `%USERPROFILE%\.claude\cache\gateway-models.json` on Windows and `~/.claude/cache/gateway-models.json` elsewhere.